Code Review is a Claude feature for organizations on Team and Enterprise plans. With it, Claude reviews the pull requests in GitHub repositories. Several agents read each change together with the code around it and look for issues such as logic errors, security vulnerabilities, and broken edge cases. The review is done by AI, so it can miss bugs, security vulnerabilities, or other issues. A review that reports no findings doesn't mean the code is error-free or secure.